Claude Models on Google Cloud (Anthropic managed) matches the Claude API exactly in its support for mid-conversation system messages, which add system instructions partway through a conversation. Both platforms offer the feature in the Messages API and in Managed Agents, on one set of models:

- Claude Fable 5.2, 5.1 and 5
- Claude Mythos 5.2, 5.1 and 5
- Claude Opus 5.6, 5.5, 5 and 4.8
- Claude Sonnet 5.6 and 5.5
- Claude Haiku 5.5